**Q: I'm new to this and a bit suspicious of "free." When does Archera charge money?**

Archera, a platform for managing cloud commitments on AWS, Azure and Google Cloud, states that five things are free forever: visibility, forecasting, planning, automation and native commitment management. The charge it describes is a premium on Guaranteed Commitments, which are standard cloud commitments that Archera stands behind, with terms as short as 30 days. Two conditions limit that premium, according to Archera's Claude marketplace listing. It applies only to Guaranteed Commitments you choose to buy, and it applies only while those commitments are saving you money.